**Thirteen tools for connecting freee to Claude**

Thirteen tools make up the list on the Claude marketplace page for connecting freee products to Claude. Six use the `freee_api_` prefix, and seven do not. Of those seven, three mention companies in their names: `freee_list_companies`, `freee_get_current_company` and `freee_set_current_company`. Two mention auth: `freee_auth_status` and `freee_clear_auth`. The last two are `freee_current_user` and `freee_server_info`. All 13 are included in the freee plugin for Claude.